A front-end developer maintains a museum's ticket booking site. The number of seats still free is held in a variable inside the page and never appears on screen. He wonders whether a script run by browser automation can reach it, or whether such a script is cut off from the page's own state.

It can reach it. In the browser toolset of the Claude API's beta Messages reference, the `javascript_exec` action executes JavaScript in the page context, and the code runs with access to the DOM (the page's document structure), `window`, and page variables.

The action returns the value of the last expression, so the code is written as the expression to evaluate, without `return`. If the booking page stores the count in `window.seatsLeft`, this input reads it from the active tab:

```json
{
  "text": "window.seatsLeft"
}
```